`thinking` exists as a request field on the Claude Messages API (`messages/create`), where its `type` picks the thinking mode:

```json
{
  "thinking": {"type": "adaptive"}
}
```

Agents in Claude Managed Agents lack this field. The thinking configuration there comes from Managed Agents itself, which uses adaptive thinking (Claude determines whether and how much to think) on all but the Claude 4.5 models. Those models get extended thinking with a token budget that is fixed.